**Q: Before MRTR, how did teams with several MCP server instances connect an elicitation answer back to the right tool call?**

Mainly with shared storage. According to SEP-2322, the Model Context Protocol proposal for Multi Round-Trip Requests (MRTR) created on 2026-02-03, the main solution was a storage layer shared across all server instances. It let the servers match an elicitation response that arrived at one instance with the original, ongoing tool call on a different instance. PostgreSQL, Redis and DynamoDB are the proposal's examples of such a layer. The gap existed because load balancers routed the response independently of the tool call. MRTR was designed to handle these exchanges without requiring that shared layer.